**How do I know my eval can even show an improvement before I start tuning?**

*I have a working eval for my Claude-powered app and I'm about to start iterating on prompts. Is there anything I should calculate first?*

Yes. Before hill-climbing (repeatedly changing the app and re-running a fixed eval to move a score), take three numbers from your baseline run. The first is the noise floor on the metric you are targeting. The second is the headroom, which is the ceiling minus the baseline score. The third is the smallest improvement you would act on. Put them side by side, using the baseline at the rep count you really run. Together they tell you whether the eval can detect the win you are after before you spend any rounds on it.